# The `/add-commerce-flow` command in commerce-builder

The commerce-builder plugin for Claude Code, kept in the GitHub repository anthropics/commerce-agents, includes a command for extending a commerce agent that already runs on the repository's reference packages. It is typed as `/add-commerce-flow <flow-name>` and adds one flow, meaning one area of shopping or merchant work with its own skill and tools. The command does three jobs: it copies the flow's skill from the reference, wires the tools that the flow calls, and authors the flow's first eval cases.

Ten flows are available. The five shopping flows are `search-discovery`, `planning-goals`, `purchase-research`, `memory-personalization` and `customer-care`. The five merchant flows are `performance-insights`, `catalog-listings`, `inventory-operations`, `pricing-promotions` and `marketing-campaigns`. Shopping flows belong in a shopping agent and merchant flows in a merchant agent. When the user gives no recognized flow name, the command instructs Claude to list all ten, one line each with the two groups kept apart, and to ask which one is wanted.

Cart, checkout and presentation are absent from the list on purpose. Every agent already carries those tools, and their rules sit in the static prompt and the tool descriptions. A user who asks to "add cart" or "add UI" therefore gets a check of the base tools, with their behaviors pinned in eval cases.

Before anything is copied, the command has Claude find two things. One is the reference, `anthropics/commerce-agents`, which may be the current repo, a local clone or a fresh clone. The other is the user's agent, identified by its skills directory, backend and config. If no agent exists, Claude is told to stop and suggest `/scaffold-commerce-agent`, the plugin's command for scaffolding a new one.